A technology can matter by being used everywhere or by being indispensable for a particular application. Enormous cumulative impact across countless projects, despite rarely being the critical tool, is the pattern of BLAST. Data that cannot be obtained any other way, from a method too complicated for broad adoption, is the pattern of cryo-electron tomography: "When you need it, nothing else works". These examples illustrate the Technology Development framework in the bio-research plugin's Optimization Function Selection skill, in anthropics/knowledge-work-plugins.